**Q: I'm new to plugin evals. I have a folder of sample files that Claude should be able to look at during a test. Where do I declare it?**

List it under `context.add_dirs` in the `case.yaml` that sits beside the case's `prompt.md`. Each entry is a fixture directory that Claude can read while `claude plugin eval` runs your Claude Code plugin's case. This example lets Claude read `resources/` and also seeds the otherwise empty workspace from a script:

```yaml
schema_version: "1.1"
name: changelog-from-diff
tags: [smoke]
context:
  scaffold_script: fixture.sh
  add_dirs: [resources]
```

Both `schema_version: "1.1"` and `name` are required. The `fixture.sh` script is executed only if you pass `--scaffold`, and it runs as you, outside the agent's sandbox. Plugin evals need Claude Code v2.1.269 or later.